An old blog post taught the author of a crossword-construction helper to hand-pick how many tokens Claude may spend reasoning: small for short clues, large for full grids. Moving to Claude Sonnet 5.6, he wonders where those hand-tuned numbers go.

The post described extended thinking, the manual mode of earlier Claude models, in which the developer sets `budget_tokens`. Claude Sonnet 5.6 uses a different approach, adaptive thinking, which lets the model choose how much to think, guided by the effort parameter. Claude Mythos 5.1, Claude Fable 5.2, Claude Opus 5.6 and Claude Haiku 5.5 use adaptive thinking as well. It is listed as always on for all of these except Claude Haiku 5.5, which is listed simply as "Adaptive".

For the crossword helper, the steering moves from token numbers to effort, whose Claude API default on Claude Sonnet 5.6 is `medium`.